Privacy Reg Gap Checker is an agent in the `privacy-legal` plugin of Anthropic's Claude for Legal that diffs a new or changed regulation against current privacy policy and practice. Privacy Policy Monitor, also in that plugin, sweeps saved PIAs (Privacy Impact Assessments), DPA (data processing agreement) reviews and triage results for policy drift. Their findings are drafts for attorney review. The commands, in the same order:

```
/privacy-legal:reg-gap-analysis
/privacy-legal:policy-monitor
```